**Q: What changed in Claude Code 2.1.174?**

Two additions came with that version. The first is the `wheelScrollAccelerationEnabled` setting, which lets you disable mouse-wheel scroll acceleration in Claude Code's fullscreen mode. The second applies to VS Code, where the Account & usage dialog, opened with `/usage`, gained usage attribution. The dialog shows cache misses, long context and subagents, along with breakdowns per skill, per agent, per plugin and per MCP. You can view those figures over the last 24h or the last 7d. The changelog marks the usage attribution item as a VS Code change, while the scroll setting concerns fullscreen mode.